**Q: Does "Can view" on a Claude project mean read-only, as in my colleague can't even chat there?**

They can chat. With "Can view," a member sees the project's contents, knowledge and instructions and can chat within the project, but can't edit it.

"Can edit" is the other of the two levels for shared classic projects on Team and Enterprise plans. It lets a member modify the project instructions and knowledge, update member settings, and actively contribute. On Enterprise plans, it also lets them add project tags. Be careful with those: tag names and values are visible to every user in your organization, so sensitive information doesn't belong in them.